A travel-planning agent on the Claude API occasionally keeps searching flights and never settles on an itinerary. The developer added a counter that kills the loop after a fixed number of calls. The endless runs are gone, but those users now get nothing back.

A cap on calls per task, enforced by the application's code, is a crude stop for a loop that never finishes. The model cannot see the cap, so it has no reason to wrap up before the cut.

The missing piece is a last-call message. On the turn before the cap, the code tells the model that its next call is its last, so it answers with what it has instead of being cut off. Before adding a message the model sees, the developer should check the target model's migration guidance, then run the eval, since pressure to finish can cost quality.